Through the Usage and Cost Analytics API, an organization queries its Claude Platform usage and cost data using dimensions and filters. Several conditions apply. Requests involve a beta header, date ranges and time buckets have limits, and results are subject to data freshness. The credentials to use are specified per organization type and platform. For integrations built on the legacy reports, a migration table covers the move. Details are at `https://platform.claude.com/docs/en/manage-claude/usage-cost-analytics-api.md`.